A freelance developer named Tomás is writing his first custom command for Claude Code and is unsure what belongs at the very top of the file.

The complete command template in the `documentation-patterns.md` reference, part of the command-development skill in the plugin-dev plugin (GitHub repository anthropics/claude-plugins-official), begins with YAML frontmatter, a block of settings between two `---` lines:

```markdown
---
description: Clear, actionable description under 60 chars
argument-hint: [arg1] [arg2] [optional-arg]
allowed-tools: Read, Bash(git:*)
model: sonnet
---
```

Four fields appear. `description` holds a clear, actionable description under 60 characters. `argument-hint` shows the arguments, here two followed by an optional one. `allowed-tools` lists tools, with `Read, Bash(git:*)` as the template's value. `model` names a model, which is `sonnet` in the template. Tomás can copy the block, replace the values with his own, and trim his description until it fits under 60 characters.